# Evidence and dispute in the On-Call Kit

Anthropic's oncall-kit, a reference implementation of a Claude agent for a team's incident channel, attaches checkable evidence to several kinds of output. Its onboarding page, `ONBOARD.md`, explains how an engineer uses that evidence.

Diagnoses are the first case. Behind every claim is a link to a query, panel or diff, and engineers are advised to click one such link before they act. An unlinked claim carries the label of a hypothesis and deserves only that standing. The stated confidence is described as honest, so "Medium" means medium, and a line headed "would change my mind" names exactly what a doubtful reader should check.

Stale flags are the second. In channels that run the lifecycle sweep, a scheduled check of open incidents for abandonment, `stale` is the one state the agent reports by itself. It rests on three independent signs: the symptom is missing from the latest finished run, the alert feed contains nothing naming the incident, and the thread has stayed quiet beyond the policy window. Each flag includes an evidence one-liner, which makes it cheap to dispute. The flag is a nudge to close the incident or post an update, never a closure.

Paging is the third. Whether the agent paged or held back, `paging-log.md` contains its reasoning and the exact criteria evaluation. Disagreements are raised in the channel, and thresholds change through a pull request to `ONCALL.md`.

An engineer who objects in the thread triggers a standing rule. The agent is required to take the objection as a hypothesis, test it against the data and bring back evidence either way, without defending its first answer. `ONBOARD.md` presents this as intentional, because the engineer has context the agent lacks.